A backend developer at a small accounting firm keeps pasting the team's two-page method for reading financial statements into every API request. She wants to store that method once and refer to it by an ID.

A custom skill on the Claude API does this. It is a package of expertise you create to teach Claude your own workflows and domain knowledge. The Claude Cookbook tutorial "Building custom Skills for Claude" (published October 15, 2025) uploads its first example, a financial ratio calculator, from the folder `custom_skills/analyzing-financial-statements` under the display name "Financial Ratio Analyzer". Its `create_skill` helper wraps this call in the Anthropic Python SDK:

```python
import os
from anthropic import Anthropic
from anthropic.lib import files_from_dir

client = Anthropic(api_key=os.getenv("ANTHROPIC_API_KEY"))

skill = client.skills.create(
    display_name="Financial Ratio Analyzer",
    files=files_from_dir("custom_skills/analyzing-financial-statements"),
)
```

`files_from_dir` takes the path of the skill's directory. The Skills API is generally available in SDK 2.x, so `client.skills` needs no beta header.